**The session `budget` as a fan-out guardrail**

`budget` is a session setting in Claude Managed Agents (beta) that enforces a cap on list cost, meaning token cost at public list rates. In an orchestrator team it covers the whole team, across every thread. It matters because fan-out is data-dependent: the orchestrator chooses how many workers to spawn, and the prompt sets no ceiling. If spawning ever ran on without end, the session would pause on reaching the cap, and the bill would stop climbing.